Kwame sells refurbished bicycles online. He knows the shops in his town, but he has no idea which websites he is up against in unpaid search results, or which of their pages pull in visitors. Competitor research in the Ubersuggest plugin for Claude is aimed at that gap. The plugin's marketplace listing names three things it does: find organic competitors (sites competing in unpaid results), compare keyword overlap, and uncover the pages driving those competitors' traffic. The tool list includes one called `competitors`. Because the plugin takes plain-language questions, Kwame can connect his Ubersuggest account and ask Claude who his organic competitors are, which keywords they share with his shop, and which of their pages bring them traffic. What he can retrieve depends on the limits of his Ubersuggest plan.